**Turn one analyzes sales in Excel, turn two builds slides, so I tack on PowerPoint. Cache hit or miss?**

That's a miss. On the Claude Messages API, Agent Skills render into the system prompt, so going from `[xlsx]` to `[xlsx, pptx]` changes the prefix that prompt caching matches on. In Python:

```python
tools = [{"type": "code_execution_20250825", "name": "code_execution"}]

# Request 1
container = {
    "skills": [{"type": "anthropic", "skill_id": "xlsx", "version": "latest"}]
}

# Request 2: prefix change, cache miss
container = {
    "skills": [
        {"type": "anthropic", "skill_id": "xlsx", "version": "latest"},
        {"type": "anthropic", "skill_id": "pptx", "version": "latest"},
    ]
}
```

The `tools` value is the same both times; the added `pptx` entry is what causes the miss. An identical Skills list on both requests would be a cache hit. Weigh that against the fact that including unused Skills impacts performance.